`claude_insights_attribution_setting_updated` is a Compliance API activity, listed by GET `/v1/compliance/activities`, that records an organization admin setting one organization-level option for Smart Reports. The option allows Smart Reports to be opened in the attributed rendering, meaning the version of a report that ties findings to individual, identified members. While the option is off, that rendering cannot be opened by any member.